After a routine tool upgrade, the weekly report for a veterinary-clinic scheduler stops parsing. Its script reads a list of Claude agents from the Anthropic CLI (`ant`) as YAML, and the output no longer has the shape that the parser expects. The cause is a version change: in `ant` 2.17.0, the `yaml` form of lists and streams changes to one YAML list.

The format meant for scripts is `jsonl`, JSON lines. Scripts should read both lists and streams with `--format jsonl`, which keeps them off the YAML form that changes between versions.

```sh
ant beta:agents list --transform '{id,name,model}' --format jsonl
```

The `--transform` flag here trims each agent to three fields, since on list endpoints it applies per item. The developer updates the parser to read JSON lines.